Step 4 of `/author-commerce-evals`, in the commerce-builder Claude Code plugin, is "Run, gate, iterate". Cases run live with recording on, and each failure is reported with its scorer and with whether the agent or the case is wrong. CI replays the recordings against a baseline file of known failures kept beside them, so a new failure fails the build. After every prompt, skill or runtime change, the recordings and the baseline are refreshed in the same change. Live runs are scheduled according to the commerce-evals skill's run pattern.